Scrolling through a neighborhood group chat, a retired teacher named Walter opened a link to a Claude conversation that someone had shared. Part of it struck him as harmful. He took a screenshot and asked the group's admin to delete the message, but he also wanted Anthropic to know about the conversation itself.

Walter has two ways to report it. The in-product route is the "report" button on the shared content, which he can use right where he is reading. The alternative is Anthropic's standalone reporting form, linked from the Claude Help Center. Both apply to all content within a shared Claude conversation, so it does not matter which part of the exchange troubled him. Reporting publicly shared content is open to members of the public as well as to Claude users.